An elevator-maintenance agent looks up service records through tools, and its backend condenses the history the moment a size limit is crossed. Some of those attempts are rejected outright with a 400.

The agent uses on-demand compaction on the Claude API (beta, header `compact-2026-09-04`) with `claude-sonnet-5-6`, sending the `compaction` parameter to get a summary. The API rejects that request when the last `assistant` turn ends in a tool call that has no result yet. The order that works is to send that turn's tool results first and compact afterwards.

A second 400 applies to models with preserved thinking. Its message says a thinking block is `bound to a different conversation`, which means a thinking block in the compaction request failed the API's prefix check. The application handles that error in code and then compacts.